**Flows in the Zoom Contact Center API**

The Zoom plugin, a partner-built Claude plugin in Anthropic's knowledge-work-plugins repository on GitHub (`partner-built/zoom-plugin`), carries an endpoint inventory for the Zoom Contact Center API in `skills/rest-api/references/contact-center.md`. The inventory groups operations by tag. Among its tags are Flows with 11 operations, Inboxes with 18, Logs with 5, Messaging with 1, Notes with 4 and Operating Hours with 14. Every path is appended to the base URL `https://api.zoom.us/v2`.

The 11 Flows operations fall into three groups. The first handles the flow itself. On the collection path `/contact_center/flows`, GET lists flows (operation ID `listFlows`) and POST imports a flow (`ImportFlow`). On the single-flow path `/contact_center/flows/{flowId}`, GET retrieves the flow (`getAFlow`), PATCH edits it (`EditFlow`) and DELETE deletes it (`DeleteFlow`).

Two further operations are actions on one flow. Exporting uses GET, and publishing uses PUT:

```
GET /contact_center/flows/{flowId}/export     ExportFlow
PUT /contact_center/flows/{flowId}/publish    PublishFlow
```

The remaining four concern entry points. Three share the path `/contact_center/flows/{flowId}/entry_points`: GET lists the flow's entry points (`ListFlowEntryPoints`), POST adds entry points (`AddFlowEntryPoints`) and DELETE removes them (`RemoveFlowEntryPoints`). The fourth, `GET /contact_center/flows_entry_points` (`ListentryPoints`), lists entry points and takes no flow ID in its path.

Five operations on flows, two actions and four entry-point operations account for the tag's total of 11.